**`BetaThinkingTypes`**

`BetaThinkingTypes` is the object in the Claude platform's beta Models API that lists which `thinking.type` values a model accepts on requests. The API reference instructs readers to take each key on its own, and gives an example: `enabled` can be false while `disabled` is true. One key's value therefore cannot be inferred from another's. The excerpt below shows just those two keys in that state.

```json
{
  "disabled": {"supported": true},
  "enabled": {"supported": false}
}
```